The Select actions, which drive generic lists in Claude Code, also control the file list of the earlier diff viewer, through their default keys and your `Select` bindings. `/diff` opens that viewer outside fullscreen rendering when the `cc-plugin-diff` mod is disabled. `select:previous` and `select:next` move to the previous and next file, and `Enter` opens the selected file's diff through `select:accept`. To change one of those keys for the file list alone, bind the Select action in a `DiffDialog` block. Versions before v2.1.283 ignored `Select` bindings here.